During code review, Daniel notices that a teammate's request for a spending cap's details carries no version header. He wonders whether the call is malformed and should be blocked from merging.

On the Claude API's Get Spend Limit endpoint (`GET /v1/organizations/spend_limits/{spend_limit_id}`, in the beta organization API), `anthropic-version` is an optional string header, so this endpoint does not require it. If the team prefers to send it, Anthropic's example for the endpoint uses the value `2026-10-21`:

```bash
curl https://api.anthropic.com/v1/organizations/spend_limits/$SPEND_LIMIT_ID \
    -H 'anthropic-version: 2026-10-21' \
    -H "Authorization: Bearer $ANTHROPIC_API_KEY"
```

Daniel can accept the request without the header or suggest adding that line.